Dark Gray and White are the background and text colors of Tech Innovation, a theme in the theme-factory skill found in Anthropic's anthropics/skills GitHub repository. Dark Gray, hex `#1e1e1e`, is listed for "Deep backgrounds." White, hex `#ffffff`, is listed for "Clean text and contrast." The other two colors in the four-color palette are Electric Blue and Neon Cyan.